Run timings in Claude Managed Agents (beta) answer "when" and not "why". The events of a dynamic workflow run indicate the times at which each phase and each thread ran. They leave out what the workflow, the plan the agent wrote for the run, made those phases and threads wait for. A cause that seems obvious from the timeline can therefore be wrong. For that reason the workflow should be read before changing anything, including when the intended change is in the client's own code.